`claude_chat_access_failed` is an activity type in Anthropic's Compliance API feed, which is listed with `GET /v1/compliance/activities`. Its object name is `ClaudeChatAccessFailed`. The activity records that a user was denied access to a Claude.ai chat conversation. The string field `claude_chat_id` identifies the conversation that the user was denied access to, with a value such as "claude_chat_01Ab...".